Knowing what a chunk says is one thing; knowing where it fits in the document and how it connects to other sections is another. A retrieval system in a retrieval-augmented generation (RAG) pipeline is helped with both when Claude adds a snippet of context to every chunk before it is stored. The technique that provides this is contextual retrieval, which the "Claude with Amazon Bedrock" course on Claude Academy teaches.